**`cat` on a huge log file: cut the result before sending it**

Printing a very long file through Claude's bash tool can create token limit trouble, and the Claude API doesn't truncate tool results: an oversized request is rejected. The application therefore shortens the text itself. One approach in Python keeps the opening lines, 100 by default, appends how many lines existed in total, and leaves shorter output alone. That helper is `truncate_output`:

```python
def truncate_output(output, max_lines=100):
    lines = output.split("\n")
    if len(lines) > max_lines:
        truncated = "\n".join(lines[:max_lines])
        return f"{truncated}\n\n... Output truncated ({len(lines)} total lines) ..."
    return output
```